**Q: What arguments does `makeColors` take, and which key is the background?**

`makeColors` builds a theme for a Claude Code mod that recolors the Desktop app's Code tab (v2.1.324 or later there). Pass a `label` plus `light` and `dark` objects:

```javascript
const { theme } = makeColors({
  label: 'Paper',
  light: {
    gray: { anchors: { 'surface-0': '#efe6d3', 'text-primary': '#2a241d', 'text-muted': '#6a5f50' } },
  },
  dark: {
    gray: { anchors: { 'surface-0': '#1f1a15', 'text-primary': '#f0e7d7', 'text-muted': '#aca08d' } },
  },
})
```

The background is `surface-0`. `text-primary` is the main text, and `text-muted` is the faint text. These values give cream in light mode and dark brown in dark mode. Replace them with other six-digit hex colors for your own palette.